Could another organization's request read a prompt prefix that yours has cached with Claude? It can't, on any platform, because entries never cross organization boundaries. How far an entry reaches inside an organization depends on where the model runs. On Microsoft Foundry, Claude Platform on AWS and the Claude API, it stays within one workspace. On Google Cloud and Amazon Bedrock, the isolation scope of the prompt cache is the organization itself.